# Questions about Claude Code plugin terminology

**What does "plugin" mean in Claude Code?**
It means a directory of components that Claude Code installs and loads together as one unit. The components can be skills, agents, hooks, MCP servers, or other types.

**Is the JetBrains plugin one of these?**
No. The JetBrains plugin is how you run Claude Code inside a JetBrains IDE, and the VS Code extension does the same job for VS Code. Neither one is a Claude Code plugin, even though the JetBrains one shares the word.

**What is a mod?**
A mod is a Claude Code plugin that contains a hooks module. Hooks run at points in the Claude Code lifecycle, and in a hooks module they are written as JavaScript functions. Beyond that, a hooks module can draw panes and add commands.

**Is every plugin a mod?**
Only plugins with a hooks module get that name. A plugin holding skills, agents, and an MCP server but no hooks module is a plugin and not a mod.

**Do mods always have to be installed separately?**
Not all of them. Some mods are built into Claude Code.

**Where can I see real plugins and try one?**
Open a Claude Code terminal session, run `/plugin`, and go to the **Discover** tab. It lists the plugins from your marketplaces, which are catalogs of plugins, and you can install one from that tab.